Before approving a prototype, a product manager named Lucía wants a simple list: what must a shopper tell the support bot, and what comes back? The prototype follows the Claude Cookbook's customer service agent recipe (April 3, 2024), written in Python for the Claude API.

The recipe defines three client-side tools, meaning functions that Claude requests and the developer's code runs. Each takes a single required string:

- `get_customer_info` needs `customer_id` and returns the customer's name, email and phone number.
- `get_order_details` needs `order_id` and returns the order ID, product name, quantity, price and order status.
- `cancel_order` needs `order_id` and cancels that order.

Lucía can now see that contact questions depend on a customer ID such as "C1", while status checks and cancellations depend on an order ID such as "O2".